A startup's only operations engineer already has a broad AWS profile on the team's Linux server, which he uses for managing infrastructure. To save time, he plans to reuse it for the SSH sessions that colleagues open from Claude Desktop on Amazon Bedrock.

That shortcut hands Claude more than model access. In a Claude Desktop SSH remote session, the Claude Code engine signs in with the host's AWS profile, and the `aws` commands that Claude runs on the host use that very profile. Its permissions therefore apply to those commands too.

He should give the profile named in `inferenceBedrockProfile` access to Amazon Bedrock only, and then protect the AWS files on the host. Signing in this way requires Claude Desktop 7.37095.0 or later and a Linux or macOS host.